**Identifying your CA to the tunnel's Owner**

Verifying a newly added certificate authority (CA) on a Claude Enterprise MCP tunnel, and later confirming that the CA is still active, both depend on a value you can match against the tunnel's page. That value is the SHA-256 fingerprint of `ca.crt`. For either task, change to the directory containing the file and print it with the same OpenSSL 3 pipeline:

```bash
openssl x509 -in ca.crt -noout -fingerprint -sha256 | cut -d= -f2 | tr -d : | tr A-F a-f
```